**The make-plan skill**

`make-plan` is the planning skill of Cowork Memory, a Claude marketplace plugin for persistent memory across Cowork sessions. It creates a work plan, and it uses memory context from past sessions to do so. Requests that call for it include "make a plan", "what should we do next", "give me a roadmap" and "help me prioritize".